Samir, a data analyst, often starts a long cleanup task and walks away. He remembers that when Claude stopped to ask him something, the session would eventually move on without him. Lately he returns to find the question still on screen and no progress made.

Those questions are `AskUserQuestion` dialogs, the prompts through which Claude Code puts a question to the user. Claude Code 2.1.200 (July 3, 2026) changed them so that they no longer auto-continued by default, which explains why the dialog waited for Samir's answer.

The same release let users opt into an idle timeout through `/config`. If Samir prefers that an unanswered question not hold up the session, he opens `/config` and turns the idle timeout on. A colleague who wants every question to wait for a human reply can leave the default alone.